Anthropic's Applied AI team lists six reasons why deploying agents in production can be challenging even with a harness in place. Hosting and scaling covers where the agent runs and what scales it as usage grows. Session management covers where history and progress live. Filesystem management covers the agent's workspace and what happens to it between runs. Execution isolation covers where Claude's code executes and the blast radius if it is wrong. Credentials covers access to systems without exposing proprietary information to generated code. Observability covers reconstructing every step the agent took.